reddit-ads-ads-policy is a skill in Reddit Ads Optimizer – Automations.app, a Claude marketplace plugin made up of nine read-only skills. As the plugin's listing describes it, the skill reviews four things against official policy: Reddit paid ad copy, claims, audience context and disclosures. It appears in the plugin alongside other review skills such as reddit-ads-landing-page and reddit-ads-budget-pacing.